**Is a quick upfront prompt audit enough to rescue cheaper model settings?**

*I've seen the migration result where a mid-tier Claude model at low effort went from 0.64 to 0.98 after prompt cleanup. Can I get that from the light mechanical audit done before comparing models, and skip the transcript work?*

That is untested. The measured rescue came from a round-3 cleanup driven by transcripts on the frozen model. Whether the lighter mechanical audit, run before the model × effort comparison, recovers such configurations alone has not been measured. Some indirect evidence exists: in an earlier program, configurations with audited prompts scored far above those that only swapped the model, on the same eval. That suggests the audit recovers much of the gap, but treat it as suggestive for this specific retest.